**Where to type the question and where the answer appears**

A newly hired marketing coordinator, Aisha, has heard that she can get campaign numbers from Claude at work. She is unsure where to type the request, and whether the reply will turn up somewhere she has to go looking for.

With Claude Tag, the request is an ordinary Slack message. Aisha pastes it, mentioning `@Claude`, in the channel where her team discusses those metrics. Claude then either queries the data warehouse (the database holding analytics tables, such as BigQuery or Snowflake) or reads the channel history. Warehouse queries require the channel to have a data warehouse connection. While it works, Claude posts progress in the thread under her message, and the result lands in that same thread. Aisha can follow the whole job, from question to chart, in one place.